When creating a dream through the Anthropic CLI (`ant`), a developer can either have the input memory store updated in place or have a new memory store created. That choice became available on 2026-08-13 with release 1.23.0. It is made at creation time, through the setting called `output_behavior`.